An agent on the Claude API needs enough output room that its attempts are not truncated, and 64,000 tokens is the default figure for that. The same number is the published starting point when effort is `xhigh` or `max`, and the model's maximum output is the ceiling to use if losing one attempt to a cutoff is expensive. The figure goes in the `max_tokens` parameter, with streaming used for responses of this size. Check the target model's section of the Effort documentation first, because a value recommended there takes precedence.